An accountant's bookkeeping tool has a year of transactions in `data.csv`, and its developer wants a Claude agent to work through them. The spreadsheet sits on the application server, and the agent session needs a way to refer to it.

With Claude Managed Agents in the Python SDK, the first step is an upload. Open the file in binary mode (`"rb"`) and pass the file object to `client.beta.files.upload`:

```python
import anthropic

client = anthropic.Anthropic()

with open("data.csv", "rb") as f:
    file = client.beta.files.upload(
        file=f,
    )
```

The call lives in the SDK's `beta` namespace and returns an object with an `id`. A session refers to the input by that value: `file.id` goes in as the `file_id` of an entry in `resources` when `client.beta.sessions.create` is called.